Start a readiness review with the address: it has to be public, use `https`, and sit on the default port. Next, confirm that the transport is streamable HTTP. Last, confirm that the 2025-11-25 version of MCP authorization is implemented. An MCP server that passes all three satisfies the MCP server prerequisites for accepting workload authorization grants, the beta, by-request JWTs that let agents in Claude Managed Agents obtain access tokens as themselves.